**Q: Our Managed Agents integration uses the Anthropic Ruby SDK and is a few releases behind. When did multiagent configuration, `execution_identity` and the limit errors show up?**

They were spread across several releases of the Anthropic Ruby SDK:

- 1.77.0 (2026-10-07) added `url_sources` to the Managed Agents `web_fetch` tool config.
- 1.78.0 (2026-10-09) added workflows, multiagent configuration and thread status filtering.
- 1.79.0 (2026-10-14) added `execution_identity` to Managed Agents agents.
- 2.4.0 (2026-11-02) added the session error types `tool_use_limit_reached_error` and `compaction_limit_reached_error`.

The first three are available within the 1.x line. The two session error types require 2.4.0, which comes after 2.0.0 (2026-10-21) and its breaking support for API version `2026-10-21`.